After the restart everything looked healthy to Kwame. The service was up and agent sessions reached their hosts. He still couldn't say whether his new filtering script had been found, since a typo in the folder path was quite possible.

A clean start doesn't prove it. Claude Code's self-hosted Agent Proxy looks once, at start, for its request hook, the executable named `request` in the folder that `SELF_HOSTED_AGENT_PROXY_HOOKS_DIR` names. If the folder or `request` doesn't exist, the proxy starts without a hook and logs `agent_proxy_hook_missing`. After restarting with a hook, read the proxy's log from that start through its `agent_proxy_listening` line, and check that it has no `agent_proxy_hook_missing` line. If Kwame finds one, the proxy is running without his rules.